**Q: So when the LSEG plugin's `/macro-rates` grabs the economic data, what does it ask for? And how would Claude even know the series names for a given country?**

The `/macro-rates` command in the LSEG Financial Analytics Plugin tells Claude to call the `qa_macroeconomic` tool for four key indicators: GDP growth as a quarterly series, CPI/inflation as a monthly series, the unemployment rate as a monthly series, and the policy rate or central bank rate. To find the series, the command has Claude search with wildcard mnemonic patterns, in which asterisks stand for the unknown parts of a series name. Its two examples are for the US:

```
US*GDP*
US*CPI*
```

These patterns serve to discover which series are available.